Ravi tests a web storefront from VS Code, where he connects his browser to a Claude Code session with `@browser`. After an update, Claude began asking him before acting in the browser, and he wondered whether a setting had broken.

Nothing was broken. In Claude Code 2.1.296 (October 9, 2026), Claude in Chrome was changed in VS Code to ask before browser actions in every session, including one connected with `@browser`. This matched what the terminal does.

To avoid approving step after step on the same storefront, Ravi can allow the site for the session when Claude asks, which stops the repeat asks. The allowance covers that site in that session. A new VS Code session asks before browser actions again.